**What order do the steps of a Zoom co-browsing session follow?**

Initialization comes first, and the session is started next. The PIN stage follows the start, the connection comes after the PIN, and the session finally ends. Written in short form, the sequence is init → start → PIN → connect → end. This five-step flow is the Zoom Cobrowse SDK's session lifecycle as set out by the `zoom-cobrowse-sdk` skill, which is part of the partner-built Zoom plugin in anthropics/knowledge-work-plugins on GitHub.